Blood samples in a planned five-hospital study could end up at five different labs, and the biostatistician worries that results will not be comparable across hospitals or over time.

Her concern is addressed under biological specimen collection and laboratory evaluations in Section 8.2 of the clinical trial protocol template in the anthropics/healthcare clinical-trial-protocol skill. The template asks writers to specify laboratory methods that provide for appropriate longitudinal comparison (over time) and cross-sectional comparison. Its examples are using a consistent laboratory method throughout the study and using a single, central laboratory for multi-site studies.

The same item asks for the specific test components and for the estimated volume and type of specimens needed for each test. If the team keeps more than one laboratory, the protocol must specify which evaluations each laboratory will perform.